Gwen wrote a small form that lets her support colleagues enter settings for a Claude Code plugin. When a value is rejected, the form shows only "something went wrong", and she would like it to highlight the field that caused the trouble.

Her form already saves through `claude plugin configure`, which requires Claude Code v2.1.285 or later. Combining `--values-stdin` with `--json` supplies the detail she needs:

```bash
claude plugin configure formatter@my-marketplace --values-stdin --json < values.json
```

When the command refuses a value, it saves nothing and exits `1`, and with `--json` it also prints an object on stdout that has a `refused` field. That field carries the `message`, which Gwen can display. When one option is at fault, it also carries that option's key as `option`. The form can highlight that field, and show the message alone when `option` is absent.